A procurement analyst has Claude look through supplier portals full of fine print and very wide price tables. In late December 2026 she found that small figures came through better, while her manager asked why the model provider's bill for this work might rise.

One change accounts for both. Where `builtinBrowserEnabled` is on in a third-party (3P) deployment, Claude works in the built-in browser and takes pictures of the pages it visits. Claude Desktop v19.56994.1 (2026-12-22) made those pictures larger, so small text is read better.

The larger size has a price on wide pages: their pictures use more tokens, and the model provider bills those tokens. The analyst gets the larger pictures once she runs that version with the built-in browser on. Her manager should expect more tokens for the wide tables.